A team building a restaurant point-of-sale system keeps reusable agent skills alongside its code, in `.claude/skills` at the top of the repository. A developer wonders whether they must be supplied separately for each run. Another added a new skill in the middle of a run and saw that it was not picked up.

In Claude Managed Agents (beta), mounting a repository with a `github_repository` session resource also loads any skills stored in that repository's root `.claude/skills` directory. The mount itself brings them in.

Timing explains the second developer's experience. Skills are discovered once for each session, from the repository state checked out at session start. A skill added later is not discovered in the running session, so the team starts a new session from a state that contains it. The resource's `checkout` field, which selects a branch or commit, thus also determines which skills are found.